Older plugin versions in a Claude Enterprise organization show no displayed version number if they were stored before August 2026, when claude.ai started recording it; the Claude Plugins API returns `null` for them. A plugin synchronized from a repository may show a number that did not come from its manifest, because the `version` in its `marketplace.json` entry can stand in. Both behaviors concern the plugin version field `manifest_version`.